**Side effects of Test a Telemetry Destination**

The Claude API endpoint `POST /v1/organizations/telemetry_destinations/{destination_id}/test` sends a test span to a telemetry destination and leaves the destination's record as it was. Three things stay unchanged by the call: the destination's configuration, its `state` field and its `delivery_health` field. The outcome of the test is reported in the response's `result`, and it is not written into those fields.